"If we block edits on the website, won't people just make them from Slack?" A developer at a coworking-space operator raises this while planning how to protect the Claude settings that her Terraform configuration applies to the members' help channels.

One setting covers both places. Claude Tag read-only mode limits manual changes to Claude Tag in claude.ai and in Slack. It is an organization setting, and an organization owner is the person who turns it on, so she asks an owner to enable **API / Terraform read-only mode** on the **Advanced** tab of Claude Tag's **Slack** page in claude.ai.

Her Terraform runs carry on as before, because Claude Tag API endpoints respond the same way with the mode on or off. The mode has exceptions, so some manual changes stay allowed. The Claude Tag API is a beta limited to Claude Enterprise organizations.